**`metadata` on `session.updated` (Managed Agents on Amazon Bedrock, beta)**

`metadata` is an optional map of strings on the `session.updated` event, which is emitted after a session update changes a field. When it has entries, it is the session's complete metadata as it stands after the update. An absent field or an empty `{}` is ambiguous: the metadata may have been left unchanged, or it may have been cleared. Read the session itself to get the metadata in that case.